**Troubleshooting: a screenshot in a `tool_result` fails with a validation error**

*Symptom.* An application using Claude's computer use or browser use toolset returns a large screenshot or zoom image in a `tool_result`, the block that carries a tool's output back to Claude. The Claude API answers with a validation error, although ordinary images of similar size go through in the Messages API.

*Cause.* Ordinary oversized images are normally scaled down automatically. They are rejected when they go past the API's request limits or when their block opts in with `"transformations": {"oversized_image": "error"}`. Screenshots and zoom images returned to these two toolsets follow a different rule: when one exceeds the model's image limits, the API refuses it and performs no resize.

*Fix.* Move both conversions into the application.

1. Shrink each screenshot or zoom image so that it fits the model's limits before placing it in the `tool_result`.
2. When Claude returns a coordinate, treat it as a pixel position in the shrunken image and scale it back up to the dimensions of the screen.

*Follow-up symptom: clicks miss on a HiDPI display.* On such displays the pixels in a screenshot can differ from the logical coordinates of the screen. When they differ, scaling back to screenshot pixels leaves one step undone. Divide the result by the display scale factor as well before acting on the screen.